Code that parses the Claude API's list of a Claude Enterprise tenant's RBAC (role-based access control) Groups needs three things: the groups, a flag for further results, and a token for the next page. These arrive as `data` (an array whose elements are `BetaRBACGroup` objects), `has_more` (boolean) and `next_page` (string or null, so the parser must accept null). Together they form the top level of the response from `GET /v1/organizations/rbac_groups`, the beta List RBAC Groups endpoint, which is limited to Claude Enterprise organizations.